Who should strip Claude's leftover reasoning, the app or the server? That question stalls a knitting-pattern assistant whose long chats get summarized while the newest exchange is carried forward.

With threshold compaction (beta on the Messages API, `compact_20260112` edit), turns reinserted after the `compaction` block, which holds the summary, may contain thinking blocks produced with the full history present. On models with preserved thinking they fail the prefix check, which can cause a 400 error. Two routes avoid it:

1. Application code filters `thinking` and `redacted_thinking` blocks out of the assistant turn.
2. The API drops them. Set `prefix_mismatch_behavior` to `"drop_block"` in the thinking block binding settings and send the `thinking-binding-controls-2026-08-01` beta header.

The second route has a condition on Claude Sonnet 5.5 and Claude Haiku 5.5: it works only with `thinking: {"type": "adaptive"}`. Any other thinking setting on those two models calls for the first route.